Mid-conversation system messages, which are `{"role": "system"}` entries appended to `messages` in the Claude Messages API, have two effects on supported models such as `claude-opus-5-6`. First, the cached prefix (the earlier prompt content stored by prompt caching) stays the same, so the next request still reads it from cache. Second, the appended instruction is applied as a system instruction. It is not treated as ordinary user text, even though it appears among the conversation's turns.